**Rolling back a Plugin pins it**

Rolling an organization-owned Plugin back to an earlier stored version has a lasting side effect: the version that members receive becomes pinned, and there is currently no way to unpin it, whether through the Claude API or in claude.ai. New versions uploaded through the API afterward are kept in storage without replacing the served one. The call that selects the served version is `POST /v1/organizations/plugins/{plugin_id}`, named Update Plugin in the beta Organization endpoints.